Solve Intelligence, a patent plugin in the Claude marketplace, lists several kinds of request that its users can make of Claude. According to the listing, a user can ask Claude to find prior art or infringing products and to conduct legal research. The same listing says that Claude can be asked to map claims to standards and to analyse or draft patent documents.